Anthropic's Salesforce case study, originally published Oct 26 2026, reported that quality in Salesforce engineering rose alongside productivity. Its evidence was that incidents fell 5% even as pull request volume climbed. The study presents this among the results that followed Salesforce's decision to make Claude Code the primary AI agent across engineering.